**Q: New to this. I just installed Claude Desktop and I'm staring at the sign-in screen. Where do I enter the settings for a third-party provider?**

Those settings live in the in-app configuration window, which you open through the Developer menu in two steps:

1. Choose **Help → Troubleshooting → Enable Developer Mode**.
2. Choose **Developer → Configure Third-Party Inference…**.

Where the menus sit depends on your platform. On macOS, use the menu bar. On Windows and Linux, use the application menu ☰ in the top-left of the sign-in screen. One exception applies: if a Claude Desktop configuration sets `developerModeEnabled` to `false`, neither the **Enable Developer Mode** item nor the **Developer** menu appears.